A book club organizer hosts author readings on the club's website and finds that side messages distract the audience. He would like text messages and polls turned off while captions stay on.

The site runs Client View of the Zoom Meeting SDK for Web, and `ZoomMtg.init()` has feature toggles for this. The `zoom-meeting-sdk-web` skill in Anthropic's knowledge-work-plugins repository lists five, and every one defaults to true. `isSupportChat` controls chat, `isSupportCC` controls closed captions, `isSupportBreakout` controls breakout rooms, `isSupportPolling` controls polling, and `isSupportQA` controls Q&A for webinars.

Since all five start enabled, he only sets the two he wants gone to false and leaves `isSupportCC` alone:

```javascript
ZoomMtg.init({
  leaveUrl: 'https://yoursite.com/meeting-ended',
  isSupportChat: false,
  isSupportPolling: false,
});
```